Marta runs a small agency and wants one script that writes a line whenever something happens in a Claude Code session: which session, which folder, what kind of event. She had planned a separate script per event with the name typed into each.

Claude Code hooks are user-defined handlers that run automatically at points in a session, and they already receive these details. Hook events get a set of common JSON fields in addition to their event-specific ones. A command hook reads the JSON from stdin, and an HTTP hook gets it as the POST request body. `session_id` is the current session identifier, `cwd` is the working directory when the hook is invoked, and `hook_event_name` names the event that fired.

```python
import json, sys

data = json.load(sys.stdin)
with open("/tmp/events.log", "a") as log:
    print(data["session_id"], data["cwd"], data["hook_event_name"], file=log)
```

That one Python command hook can serve several events.